Moving an application from `claude-opus-4-8` to `claude-fable-5-2`, or from `claude-sonnet-4-6` to `claude-sonnet-5-5`, does not mean hunting for a different way to send prompts. Every Claude model can be called through the same direct prompting interface, the Messages API, whose only support status is "Available" for all models. Availability is a separate matter from data handling: the Messages API's zero data retention eligibility still has restrictions for Covered Models.